To learn how many tokens Claude Enterprise sessions consumed or what they cost, use the Claude Enterprise Analytics API, or OpenTelemetry logging in the case of Cowork and Claude Code. To learn which terminal type or workspace paths a session involved, which is host and device metadata, turn to OpenTelemetry logging. Neither category appears in the Compliance API session endpoints, whether you call the local family or the remote family.